**A teammate guesses prompt caching trims maybe 10 or 20 percent off an agent's bill. Is that the right ballpark?**

That guess is far below Anthropic's coding-agent figures. Re-pricing SWE-bench Pro runs over 478 problems showed that without prompt caching they would have cost 2.4 to 5.4 times the metered cost.

For Claude Opus 5.5 the multiple rose with effort: 2.4 at `low`, 3.3 at `medium`, 3.8 at `high` and 5.4 at `xhigh`, the last from a single run. Claude Sonnet 5.5 came to 2.4 at `medium` and 3.1 at `high` with cache reads at $0.10 USD per million tokens. Priced at the $0.20 USD launch rate, its `high` figure is 2.8. All of these come from recorded token counts, with every input token charged at the input price for the uncached case.